**Q: I'm new to MCP and keep seeing the word "roots". What does it mean?**

In the Model Context Protocol (MCP), a root is a filesystem location that a client exposes to a server. The Roots feature standardizes how a client says "these are the directories and files I consider relevant," so that the server can focus its operations there. A server can ask for the list of roots, provided the client supports the feature.

Two caveats matter to a newcomer. Roots are guidance only, and the protocol does not force a server to stay inside them. Also, Roots is deprecated as of protocol version `2026-07-28`, so new implementations SHOULD NOT adopt it and should pass directories or files through tool parameters, resource URIs, or server configuration.